The dcf-model skill in Anthropic's financial-services repository requires sensitivity tables in its Discounted Cash Flow models to have an odd number of rows and columns, normally 5×5 and sometimes 7×7, which guarantees a true center cell. The middle row and column headers must equal the model's actual assumptions: with a base WACC (weighted average cost of capital) of 9.0% and terminal growth of 3.0%, those are the middle values. The center cell then has to match the model's implied share price, confirming the table is built correctly. It gets a medium-blue fill, `#BDD7EE`, and bold font.